Next Token Prediction, Knowledge, Working Memory and Steerability are the four topics that a learner can study in sequence on Claude Academy. Each one has its own section, and together they form the middle of a course that begins with "Getting started" and closes its lessons with "Putting it all together and next steps". That course is "AI Capabilities and Limitations".